The office coordinator at a youth sports club is asked for a copy of a coaching agreement and for the names of the people meant to sign it. He also wants to see which templates the club has for the next season.

Both needs have matching tool names in the Signeasy plugin for Claude. Four tools concern documents:

```
signeasy_list_documents
signeasy_list_document_sources
signeasy_get_document_signers
signeasy_get_document_download_url
```

Two concern templates:

```
signeasy_list_templates
signeasy_get_template_details
```

By name, `signeasy_get_document_signers` relates to his question about signers and `signeasy_get_document_download_url` to his need for a copy, while the other two list documents and document sources. The template pair lists templates and gets template details. These six tools appear on the Signeasy page in the Claude marketplace, among 24 in total.